**Our coordinator farms out everything, even "check whether this file exists". Why does that feel wasteful?**

Because it is. Each delegation in a Claude Managed Agents multiagent session (beta) costs a round-trip plus a re-briefing. The subagent runs in an isolated thread and sees none of the coordinator's conversation, so the coordinator must write out the paths, constraints and report format, then receive the report in a later turn. For a small single-step task such as a file check, that overhead makes delegation a poor fit. State in the coordinator's `system` prompt what is too small to be worth delegating, and save subagents for work like parallel research or heavy reading.